Someone who wants real-time data about websites, mobile apps and markets while working in Claude can look to the Claude marketplace on claude.com, where one plugin is described as offering those three kinds of data. That plugin is Similarweb. Web, mobile app and market coverage is the listing's own description of it, and an "Add to Claude" option on the page lets users bring it into Claude.